**Q: When I fetch a Claude Tag Bundle's repos, I figured `repositories` was the full list and `read_only_repositories` was a subset of it. Is that right?**

No, the two arrays are split by access level. In the response of the beta Claude API endpoint Get Bundle Repositories (`GET /v1/organizations/claude_tag/bundles/{bundle_id}/repositories`), `repositories` contains the GitHub repositories where the Bundle gives Claude write access. `read_only_repositories` contains the ones where access is read-only. A repository with write access shows up only in `repositories` and is not repeated in the read-only array.

To see everything the endpoint reports for a Bundle, read both arrays. For instance, with `acme/api` in `repositories` and `acme/docs` in `read_only_repositories`, Claude has write access to the first and read-only access to the second.